**A home-built panel that needs working buttons**

Priya runs a ceramics studio and wrote a small program on her laptop that tracks kiln bookings. In her conversations with Claude, she wants a clickable calendar whose buttons change a booking, instead of a block of text.

MCP Apps in Claude Desktop on 3P fit this goal. An MCP App is an interactive widget that an MCP server returns and that Claude Desktop renders in place of a plain-text tool result. Priya can add her program as a local MCP server under **Settings > Developer** or as an extension. The widget of a local server added either way can call tools.

Her organization's settings still apply. Claude Desktop refuses the widget's call to a tool that those settings block. For a tool that they set to `ask`, version 20.3155.0 or later asks her about each call, and earlier versions refuse it.